Unified Claude, the merged chat and Cowork experience in Claude Enterprise, has a default boundary for acting without asking. It works on files and code in its cloud workspace on its own, and it asks before most actions outside that workspace. The organization decides whether a user can change this default. Users review what Claude makes before they use or share it.